A project that lacks a CLAUDE.md file can still give Claude Code its project instructions. Starting with release 2.1.277, Claude Code handles that case by reading a different file instead, the one named AGENTS.md. Users who want to change this open `/config` in Claude Code and look under "Project instructions", which is where the AGENTS.md behavior is adjusted.